Async tools on the Messages API put four duties on the application: running the slow work, keeping track of which calls are running, doing the waiting, and sending each result when it's ready. The feature is stable on select models such as Claude Sonnet 5 and lets Claude carry on while a slow custom tool runs. For developers who prefer that Anthropic run the tool loop, async tools are also offered in Claude Managed Agents.